**Q: Is there a ready-made hookify rule that keeps Claude from wrapping up before it has run any tests?**

Yes. The hookify plugin, which lives in Anthropic's claude-plugins-official GitHub repository, includes an example rule called `require-tests-run`. Its file is `plugins/hookify/examples/require-tests-stop.local.md`. Hookify lets you create hooks from lightweight markdown configuration files instead of editing `hooks.json`, and this example is one such file. The rule blocks Claude from stopping when no test commands appear in the transcript. The file name (`require-tests-stop`) differs from the rule name (`require-tests-run`), so search for the right one depending on whether you want the file or the rule.